# Questions about reading a staged MCP Inspector load run

These answers apply to MCP Inspector CLI runs that use `--load` with `--load-steps` or `--load-ramp`, which test an MCP server in consecutive stages at different load levels.

**Where are the per-stage figures?**
They are in the summary's `stages` array. Each stage that ran has a full summary there, identified by `stage`, `stepBy` and `level`. The top-level fields are totals over all the stages.

**Do thresholds such as `--load-max-p99` apply to the totals?**
No. A staged run is judged stage by stage, and the message identifies the first stage that breached.

**Does a breach end the run?**
It does only with `--load-stop-on-breach`, which needs a threshold to be set. The run then ends at the first breaching stage, and `stoppedEarly.reason` reads `threshold_breached`. Without the flag a breach doesn't halt the stages, and the exit code is still `10` if any of them breached. Any other early stop ends the whole run, not just the current stage.

**Is the summary lost on a breach?**
No. It prints in full first. The run then writes an error envelope to stderr and exits `10`.

**Why does the envelope show one `code` when two limits were broken?**
The message lists all the breaches, but `code` names only the first in a fixed order: error rate, p50, p95, p99, throughput. Breaking both the error-rate and p99 limits yields `load_error_rate_exceeded`.

**What happens on Ctrl+C or SIGTERM partway through?**
New calls stop, in-flight calls finish, and the summary of completed work prints with `stoppedEarly.reason` `interrupted`. The exit code is `130` and the envelope `code` is `interrupted`. Thresholds are skipped, so an interrupted run says nothing about passing them. Pressing Ctrl+C again exits `130` at once.